**Q: If I flip over to standard Claude Desktop, does it pull my work chats into my claude.ai account?**

No, provided the migration to Claude Enterprise isn't turned on for the device. In that case standard Claude Desktop doesn't show, import, or upload the chats, tasks, projects, and memory that Claude Desktop on third-party (3P) stores in its application-data directory.

Standard Claude Desktop does touch that directory in two ways. It reads and writes some settings files there, such as your choice of mode. It also reads the Code session records in `claude-code-sessions/`, so that it doesn't list those 3P sessions or delete their folders.